Before handing a garden-design assistant over to Claude Managed Agents, its developer adds a guessed "hosting markup" to every token in the cost sheet. That markup should come out. Claude Managed Agents bills all tokens that a session consumes at the standard per-model rates, so Claude Sonnet 5.6 costs $2 per million tokens (MTok) of input and $10 per MTok of output. Session runtime is a separate charge of $0.08 USD per session-hour and needs its own row.

Prompt caching, which lowers the cost of repeated context, keeps identical multipliers inside sessions. The cache read price has to be looked up per model: $0.10 per MTok on Claude Sonnet 5.6, $0.20 on Claude Opus 5.6 and $0.50 on Claude Opus 5. On Amazon Bedrock, AWS bills Managed Agents usage, and these rates don't apply.